**Reference: reading cost basis results from TRES Finance `assetBalance`**

For cost basis per asset-wallet pair, the tres-cost-basis skill in the TRES Finance plugin for Claude Code directs Claude to `assetBalance` and warns against `organizationBalance`. Each `assetBalance` row covers an asset in a wallet and nests a `costBasis` field from `FifoCostBasisQuery`.

```graphql
query AssetBalanceWithCostBasis($limit: Int, $offset: Int) {
  assetBalance(limit: $limit, offset: $offset) {
    totalCount
    results {
      asset {
        symbol
        name
      }
      belongsTo {
        name
      }
      calculatedBalance
      assetFifoCostBasis
      totalProfitLoss
      costBasis {
        costBasis
        totalRealizedGains
        totalShortTermRealizedGains
        totalLongTermRealizedGains
        totalCost
        totalRunningInventoryQuantity
        cogs
        proceeds
        runningBalance
      }
    }
  }
}
```

**Paging.** The first call uses `{"limit": 50, "offset": 0}`. When `totalCount` is greater than 50, Claude raises `offset` by 50 and repeats until every result has been retrieved.

**Top-level shortcuts.** `assetFifoCostBasis` is the total cost basis for the pair, and `totalProfitLoss` is the total realized profit and loss (P&L).

**Nested detail.** The `costBasis` object holds the full breakdown, and it is null when cost basis has not been calculated.

| Field | Meaning |
|---|---|
| `costBasis` / `totalCost` | Total cost of current inventory |
| `totalRealizedGains` | Net realized gains or losses |
| `totalShortTermRealizedGains` / `totalLongTermRealizedGains` | Realized gains split by holding period |
| `cogs` | Cost of goods sold for disposals |
| `proceeds` | Total proceeds from disposals |
| `totalRunningInventoryQuantity` | Current inventory quantity |
| `runningBalance` | Running token balance |

The name `costBasis` appears at two levels: it is the nested object on each row and also a field inside that object.